Two colleagues at a publishing house are splitting a Zoom chat project. Nadia is writing the part that posts as an editor, and Felix is writing a bot. They want to know which secret values each of them must collect, and from where.

Two values are common to both jobs. According to the `build-zoom-team-chat-app` skill in the Zoom plugin for Claude, the Team Chat API (messages sent as a user) and the Chatbot API (messages sent as a bot) both need the app's Client ID and Client Secret. Both are found in the Zoom Marketplace by opening the app and going to App Credentials → Development.

For Nadia's Team Chat API work, those two are the only credentials that the skill's table lists. Felix needs them as well, along with three more for the Chatbot API: the Account ID, the Bot JID and the Secret Token.